To let a Claude agent investigate a firmware bug, a drone maker's engineer zips up two codebases, the flight controller and the ground-station app, and uploads the archives by hand. Both projects live on GitHub, and the zips are stale within a day.

Claude Managed Agents has a `github_repository` resource for bringing GitHub code to an agent. It supports mounting multiple repositories, so the flight controller and the ground-station app can both be mounted for a bug that spans the two. It also supports token rotation, which covers the moment when the team replaces its GitHub token with a new one.

The engineer can drop the zip routine and use `github_repository` for both projects. Its exact shape, multi-repo mounting and token rotation are described in the GitHub documentation for Claude Managed Agents under `https://platform.claude.com/docs/en/managed-agents/` on platform.claude.com.